Feedback, goals, grow competencies and one-on-ones each have a matching tool name in one performance-management plugin on the Claude marketplace. Feedback corresponds to `find-feedback`, goals to `list-goals-for-employees`, grow competencies to `list-grow-competencies-for-employees`, and one-on-ones to `find-one-on-ones`. These four tools are part of the Lattice plugin for Claude, which connects Lattice data into Claude.